**Sequence of the two preserved-thinking checks**

The model check comes first and the prefix check second whenever the Claude API receives a replayed `thinking` block, meaning one sent back from an earlier turn. Step one asks whether the model now reading the block reads blocks from the model that produced it. Only after that does step two ask whether the conversation preceding the block is unchanged.